**Readiness probe for the Claude Code self-hosted orchestrator. HTTP status only, can't parse JSON. Options?**

Point the probe at `GET /readyz` on the orchestrator, the autoscaling process that starts runners in a Claude Code self-hosted environment (public beta on Team and Enterprise plans). It answers `200` when the most recent poll succeeded and `503` in any other case, so the status code alone carries the signal.

The endpoint requires Claude Code v2.1.341 or later. Don't use the orchestrator's `/healthz` status code for this, because that one is `200` whenever the process is alive, even while polls are failing.